**`policy_attestations` on beta user profiles**

`policy_attestations` is a field that version 1.18.0 (2026-12-07) of the Anthropic TypeScript SDK added to beta user profiles. Both reading it and writing it require the caller to pass the beta value `platform-efs-attestation-2026-11-05`. Each value in the field is either an object or null, and null withdraws it. The eligibility list methods are an exception to passing the value by hand, because they send it themselves.